Rubber-stamped code reviews were one side effect of higher code volume that Andy Fang reported: there was so much code that reviewers approved it based on whatever the AI code review agent told them, even though those agents had been brought in to make review easier. He also cited complaints about slow merges and the many CI/CD (continuous integration and delivery) processes needing an overhaul or a rethink. Fang was describing DoorDash, where he is co-founder and CTO, to Claude Code creator Boris Cherny in Anthropic's Office Hours series.